# Questions and Answers on Everyday Claude Code Problems

These answers reflect the Claude Code Troubleshooting Guide, the `troubleshooting.md` file in Anthropic's `anthropics/claude-code-monitoring-guide` repository.

**Claude Code keeps asking me to authenticate. What should I do?**
For repeated authentication prompts or login failures, the guide says to force a clean logout and login:

```bash
claude /logout
# Close terminal
# Open new terminal
claude
```

If issues persist, clear the auth data with `rm -rf ~/.config/claude-code/auth.json` and run `claude` again.

**A command froze partway through. How do I recover?**
Cancel the current operation with `Ctrl+C`. When Claude Code remains unresponsive after that, close the terminal and restart.

**Can I treat the cost metrics from telemetry as my bill?**
No. The guide notes that cost metrics are approximations, so they may not match expected values. For official billing it sends Anthropic API users to the Anthropic Console, AWS users to AWS Cost Explorer and Google Cloud users to GCP Billing.

**Where do I go when the listed fixes do not help?**
Two commands come first: `claude /doctor` runs diagnostics and `claude /bug` reports bugs. The guide then points to the official Claude Code Troubleshooting documentation and to the Claude Code GitHub Issues at https://github.com/anthropics/claude-code/issues.

**What if the remaining problem is specific to telemetry?**
Review the logs of your OpenTelemetry (OTEL) collector, open http://localhost:9090/targets to check the Prometheus targets, and verify your organization's firewall rules.